Having an MCP server push events, as opposed to polling for them, requires a subscription that stays open. The one-shot MCP Inspector CLI (`mcp-inspector --cli`) covers `events/list` and `events/poll` but has no method for such a subscription. The mcpdo connection client, which connects once and holds the connection across commands, is the tool for it. On protocol 2026-07-28 or later, where the Events extension exists, the command for push delivery is `mcpdo events/stream`.